**No role question or guided setup on first launch of Claude Desktop**

A new user of Claude Desktop on 3P (third-party deployments) may open the app for the first time and never be asked about their role or walked through plugins and connectors. Typing `/setup-claude` still starts that guided setup. Both first-start steps are skipped when an administrator has turned on "Hide feature announcements", the setting that also suppresses the "What's new" nudge and new-feature tips. Its managed-configuration key is `disableFeatureDiscovery`, which is false by default and exists from version 1.21459.0.